A cabinetmaker got a quarterly tax estimate from his connected books without trouble. Now he asks for a list of the subcontractors he paid, plus profit figures from five years back.

His books are in MYOB, which the tax-season-organizer skill in Anthropic's Small Business plugin uses for quarterly mode only, read-only and on the profit and loss side. MYOB gives net profit with a monthly or quarterly breakdown and a prior-year comparison, which is the input the quarterly estimate needs.

The skill lists three limits. MYOB offers no contractor or payee detail, so it has no role in 1099 preparation; Claude says so and falls back to PayPal, Stripe or a CSV for the payee list. It provides no bank balances. It covers three financial years only, the current one and the prior two, so the five-year-old figures are unavailable.